Rafael is coding a participant panel for a chess club's Windows video app. It should show who arrived, who left, whose camera is on and who is muted.

The Zoom plugin's example for the Zoom Video SDK on Windows, in Anthropic's knowledge-work-plugins repository, handles four user callbacks the same way. `onUserJoin`, `onUserLeave`, `onUserVideoStatusChanged` and `onUserAudioStatusChanged` each receive a list of users, typed `IVideoSDKVector<IZoomVideoSDKUser*>*`. The list is iterated with `GetCount()` and `GetItem(i)`:

```cpp
void onUserVideoStatusChanged(IZoomVideoSDKVideoHelper* helper,
                              IVideoSDKVector<IZoomVideoSDKUser*>* userList) override {
    for (int i = 0; i < userList->GetCount(); i++) {
        IZoomVideoSDKUser* user = userList->GetItem(i);
        bool isOn = user->GetVideoPipe()->getVideoStatus().isOn;
        std::wcout << L"[EVENT] Video " << (isOn ? L"ON" : L"OFF") 
                   << L": " << user->getUserName() << std::endl;
    }
}
```

Video state is read through `GetVideoPipe()`, as shown. Mute state is read directly from the user, with `user->getAudioStatus().isMuted`, and the name comes from `getUserName()`.